Claude for Legal, Anthropic's repository of legal plugins, ships every plugin with legal research connectors already configured: CourtListener, Trellis, Descrybe, Solve Intelligence and others depending on practice area. Its README says to connect a research tool before setting up anything else. The user authorizes the connectors once. From then on, according to the README, Claude pulls from authoritative sources and verifies its citations against current databases instead of relying on training knowledge.